**Pairing session transcript: locking down an agent without losing its skills**

*Two engineers are tightening an agent on Claude Managed Agents (beta, header `managed-agents-2026-04-01`), model `claude-opus-5-6`. Its sessions mount a GitHub repository whose root `.claude/skills` directory supplies skills, meaning `SKILL.md` instruction directories.*

**Ines:** I'd like to switch off tools this agent doesn't need. Can `read` go?

**Tomas:** Not if we want the repo's skills. Discovery depends on the `read` tool in the agent toolset, which is enabled by default. An agent without it loads no repository skills.

**Ines:** What does the agent get for each skill?

**Tomas:** A name, a description, and a path in the sandbox. When a task matches, it reads the `SKILL.md` along with whatever scripts and resources that skill ships.

**Ines:** Next idea: move these sessions to a self-hosted sandbox.

**Tomas:** That removes the mount itself. Self-hosted sandboxes don't support GitHub repository resources, and repository skill discovery runs in cloud sandboxes.

**Ines:** We'll stay on cloud. I also see a `.claude/skills` folder under `packages/invoices`. Is that one announced?

**Tomas:** Not at session start, because it isn't at the repository root. Its skills can still surface when the agent reads files under that subtree, so include it in our review.

**Ines:** Last one. The agent's `skills` array has an uploaded `release-process` skill, and the repo has a skill with that name. Which wins?

**Tomas:** Neither replaces the other. Both are available, each given to the agent with its own path. It works the same way when two mounted repositories share a skill name.

**Ines:** So attaching our vetted copy doesn't hide the repo's copy.

**Tomas:** Right. The repo's version loads with no review step, so we read it ourselves before mounting.